**I have a chat assistant and a voice line on the Claude API. Surely I just find the fastest config and use it for both?**

That assumes one configuration is fastest at everything, which wasn't the case in the Claude latency optimization cookbook (November 2, 2026). It chose a setting for each product according to the wait that product's users feel.

For the chat agent, the measure was p50 (median) time to last token, or TTLT: how long it takes to get the entire final response. For the phone line, it was p90 (90th percentile) time to first token, or TTFT: how long until any response from the model appears.

The rule was the same for both products: among the settings that meet the quality bar, 95% of tasks correct in this eval, the fastest at the product's own measure wins.